Jamf's self-evaluation skill in Claude Cowork, which guides engineers through performance review competencies, was tested by instruction rather than by editing code. Jamf software engineer Nick Benyo told the skill to sample a few questions from each competency instead of running the full set, and it adjusted on the fly. He said there was no code change and no redeployment. In his words to Anthropic, "The test framework was up and running in a single prompt."